# Raw video and raw audio compared: Zoom Meeting SDK for Windows

The Windows Meeting SDK reference in the partner-built Zoom plugin (Anthropic's knowledge-work-plugins repository) describes raw video and raw audio differently. Video has a resolution that the developer selects, while audio is listed as a set of format properties.

**What they share.** Raw data access needs any one of four qualifications: being the host, being a co-host, holding recording permission granted by the host, or having a recording token, named `app_privilege_token`.

**Video.** The `IZoomSDKRenderer` interface sets the resolution and manages the subscription.

| Method | Purpose | Returns |
|---|---|---|
| `setRawDataResolution(ZoomSDKResolution)` | Set resolution | `SDKError` |
| `subscribe(uint32_t userId, ZoomSDKRawDataType)` | Subscribe to video | `SDKError` |
| `unSubscribe()` | Unsubscribe | `SDKError` |
| `getResolution()` | Get resolution | `ZoomSDKResolution` |
| `getSubscribeId()` | Get user ID | `uint32_t` |

Five resolution values are available:

| Value | Frame size |
|---|---|
| `ZoomSDKResolution_90P` | 160x90 |
| `ZoomSDKResolution_180P` | 320x180 |
| `ZoomSDKResolution_360P` | 640x360 |
| `ZoomSDKResolution_720P` | 1280x720 |
| `ZoomSDKResolution_1080P` | 1920x1080 |

A call that selects 640x360 looks like this:

```cpp
videoHelper->setRawDataResolution(ZoomSDKResolution_360P);   // 640x360
```

**Audio.** According to the reference, raw audio is PCM, which is raw and uncompressed. Samples are 16-bit in little-endian byte order. A stream carries either one channel (mono) or two (stereo). The sample rate is given as 32000 Hz with the qualifier "typical", so the reference does not present that figure as guaranteed.